**Do Claude Fable 5.2 and Claude Mythos 5.2 get fast mode in the same places, or do I need to track them separately?**

One list covers both models. Fast mode, which speeds up output at premium pricing, is available for Claude Fable 5.2 and Claude Mythos 5.2 through the Messages API on four platforms:

- The Claude API
- Claude Models on Google Cloud (Anthropic managed)
- Claude Models on Google Cloud (Google managed)
- Microsoft Foundry (hosted on Anthropic)

They share the same gaps too. Neither model is listed for fast mode in Managed Agents on any platform, and neither appears under Microsoft Foundry (hosted on Azure). On the first three platforms you set `speed: "fast"` on the request. On Microsoft Foundry you omit `speed` and call a deployment of the `-fast` model.